# Comparison: Three Kinds of Workspace on Claude Platform

An organization on Claude Platform can contain workspaces of three origins. All of them organize API usage under the organization's centralized billing and administration, but they differ in how they appear and how people get access.

| | Default workspace | Additional workspace | Claude Code workspace |
| --- | --- | --- | --- |
| Origin | Present in every organization | Created by an organization admin | Created automatically by Anthropic |
| Access | Follows organization roles; no member list | Members are assigned | Members are added when they sign in to Claude Code |
| Archiving | Not possible | Possible | Disables Claude Code sign-in through Console billing for the whole organization |

**Additional workspaces** are the tool for separating projects, environments or teams. A staging workspace and a production workspace, for instance, can each be given their own members, service accounts, Developer API keys and resource limits.

**The default workspace** cannot be renamed or deleted, and the workspace endpoints treat it specially. List Workspaces returns it only when the call includes `include_default=true`. Its `wrkspc_` ID works with Get Workspace and with Update Workspace, although Update Workspace refuses a request that gives it a new name.

**The Claude Code workspace** comes into being when the first member of the organization signs in to Claude Code with a Claude Console account. That member is added to it, and so is every member who signs in later. Its purpose is to keep Claude Code traffic separate from the organization's other API workloads. The archiving row matters most here, because the effect reaches every member who signs in through Console billing.